Searching the retail folder of a demo for the code that decides who the current user is, a front-end contractor comes up short. In Anthropic's anthropics/commerce-agents repository, the ACME retail example does not keep that logic to itself. Its sessions and identity come from `demo_common/`, the host code under `examples/` that the APIs of all four vertical demos share. The session store there is `sessions.py`.

The identity model is small. A session id stands for one of two things: a demo profile or the one merchant. When the contractor traces a request and finds a session id, it points to one of those. To read how sessions are stored, she opens `demo_common/sessions.py` and leaves the retail example's own `api/` folder aside.